# Output reference: checkpoints during a Claude Enterprise MCP tunnel token switch

Several commands used to move a Claude Enterprise MCP tunnel install to a new connect token print something that decides the next move.

## Helm: which Secret do the pods read?

```bash
kubectl -n mcp-tunnel get pods -l app.kubernetes.io/instance=mcp-tunnel,app.kubernetes.io/component=gateway \
  -o jsonpath='{..env[?(@.name=="TUNNEL_TOKEN")].valueFrom.secretKeyRef.name}'
```

Proceed only when the output contains the new Secret's name and no other.

## Docker Compose: was the token stored?

This command overwrites the stored token. Confirm first that your secrets manager has the old token, and leave it there until it is revoked. Run it from the deployment directory.

```bash
(
  sudo -v && printf 'Connect token: ' && read -rs TOKEN; echo
  [ -n "$TOKEN" ] && printf %s "$TOKEN" |
    sudo install -m 0400 -o 65532 -g 65532 /dev/stdin data/connect-token &&
    sudo ls -l data/connect-token
)
```

A good listing of `data/connect-token` has the current time and a nonzero size.

## Docker Compose: did the second client authenticate?

At this point a second tunnel client has been started in the same shell. `OLD` identifies the original tunnel client container and `NEW` identifies the second one.

```bash
sleep 5; docker logs "${NEW:?}" 2>&1 | grep "at capacity" ||
  { docker logs "$NEW" 2>&1 | grep "relay authenticated" && docker stop "$OLD" && docker rm "$OLD"; }
```

The old client is removed only if the new one has authenticated.

| Output | Action |
|---|---|
| `relay authenticated` | Continue. |
| Nothing, first run | Repeat the command. |
| Nothing, second run | Remove the second tunnel client. |
| `at capacity` | Remove the second tunnel client. |